**Q: My tools return search hits and sometimes whole documents. When did Anthropic's Python SDK start supporting those as content types?**

These were two additions, two months apart. The Anthropic Python SDK added support for Search Result Content Blocks in version 0.57.0, released on 2025-07-03. Version 0.62.0 (2025-08-08) also listed search result content blocks among its API features.

Support for Documents in tool results came in version 0.66.0, released on 2025-09-03. Versions 0.57.0 through 0.65.0 have the search result blocks but predate documents in tool results. Since your tools produce both kinds of output, 0.66.0 is the earliest Python SDK release that includes both features.